An `mcp_toolset` entry in Claude Managed Agents (beta) accepts a `configs` array for per-tool permission overrides, just as the agent toolset does. Each item's `name` is the tool name that the MCP server reports. In this Python entry, replace the placeholder with such a name; that tool then waits for approval while the server's other tools run without a check:

```python
{
    "type": "mcp_toolset",
    "mcp_server_name": "github",
    "default_config": {"permission_policy": {"type": "always_allow"}},
    "configs": [
        {
            "name": "<tool name reported by the MCP server>",
            "permission_policy": {"type": "always_ask"},
        },
    ],
}
```